**Our event store mixes OCSF records from many vendors. How will I recognize the ones that came from Anthropic's Security posture activities, and which kind each one is?**

Look in `metadata`. When you map a Compliance API Security posture activity to the Open Cybersecurity Schema Framework (OCSF) 1.6.0, you set two constants: `metadata.product.vendor_name` is `Anthropic`, and `metadata.product.name` is `Compliance API`. The kind of activity is in `metadata.event_code`, which holds the activity's `type` with no change.

```json
{
  "metadata": {
    "event_code": "org_security_control_attestation_updated",
    "product": { "vendor_name": "Anthropic", "name": "Compliance API" }
  }
}
```

The product values never vary between these events, while `event_code` follows each activity's `type`.